Drivers at a car-park kiosk ask a Claude-powered helper about tariffs, and the queue grows while it answers. The developer has trimmed adjectives from the prompt for days with little change in response time.

When the goal of a `/claude-api hillclimb` run (repeated changes scored against a fixed eval) is lower latency or lower cost, the biggest levers are usually elsewhere: model choice and API parameters, namely `effort`, `max_tokens` and caching. Each one should be ruled explicitly in or out of scope before the loop starts. The kiosk developer might allow `effort`, `max_tokens` and caching while keeping the current model fixed, or open up all four.

The goal is recorded in `_state.json` as well, so a resumed session keeps cutting wait time with accuracy held:

```json
"goal": {"target": "latency_s", "direction": "lower", "hold": ["accuracy"]}
```